**Reading a session's applied effort level from the init message**

The effort level applied to a session can be read from Remote Control bridge init frames in the Claude Agent SDK for TypeScript. A value of `null` there means that none is sent. This information became available in release 0.3.234, when the `system`/`init` message, typed as `SDKSystemMessage`, gained an optional field for it. That field is named `effort`.